A developer who edits something near the start of a Claude API prompt loses the cached version of all the content that follows the edit, even though that later content is untouched. The reason is the matching rule behind prompt caching: it compares prompts as prefixes, from the front. Once two requests differ at some point, nothing past that point can be read from the cache.